# Adding Stop and Retry buttons to a PHP chat on a message thread

This how-to covers a chat interface backed by the PHP SDK (1.2.0 or later) and its helper for message threads. A message thread is a beta Messages API feature: the conversation stays on the server for a short time, and follow-up requests contain only the new messages.

**1. Set up the helper.** `$client->beta->messages->thread(...)` creates it, and `$thread->send([...])` sends a turn. Streaming a turn is among its further capabilities, next to `append`, `update`, `fork`, `params`, structured output and a tool runner on the thread.

**2. Wire the Stop button to close the stream.** A streamed turn holds the thread. Halting the display while leaving the stream half read does not release it. The handler has to close the stream or read it through to the end, and then the thread is free for the user's next message.

**3. Wire the Retry button to an empty send.** When a stream drops mid-reply, the helper does not try again by itself. Calling its send method with no messages re-sends the interrupted turn, so the handler passes nothing new.

**4. Reuse the logic in other languages.** The helper behaves the same in Python, TypeScript, C#, Go, Java, PHP and Ruby, so both handlers port without redesign. Method names need attention. In Ruby (2.2.0 or later), creation is `client.beta.messages.thread(...)` and the send method is `thread.send_message({...})`, which makes `send_message` the method to call with no messages after a drop.

| User action | What the code does |
| --- | --- |
| Stop | Close the stream, or read it to its end |
| Retry after a drop | Call the send method with no messages |